Marta tests controls at a regional building-supply chain, and the receiving slips she must examine sit in boxes with no numbered listing. They are all much alike. She cannot run a random number generator against items that have no sequence, so she needs another way to choose what to test.

The audit-support skill in Anthropic's finance plugin, in the knowledge-work-plugins repository on GitHub, names haphazard selection for this case. It applies when random selection is impractical because no sequential listing of the population exists, and when the population (all transactions subject to the control during the period) is relatively homogeneous. Marta's slips meet both conditions.

The skill states the trade-off plainly. Haphazard selection is simple and requires no technology. It is also not statistically valid, and it is susceptible to the tester's unconscious bias.